**Hey folks, my TypeScript code joins all the text blocks together and then parses the result as JSON. Will that hold up with structured outputs on Claude Sonnet 5.6?**

It can break. In a structured output from Claude Sonnet 5.6, an earlier `text` block can contain unfinished JSON, and joining it to the final block corrupts the string. Parse only the last `text` block.

Next, check how you pull out the values. The fields might not arrive in the order that your schema lists them, so look each one up by key and never by position.

If you call `client.messages.parse()` instead, add error handling around it, since in both the TypeScript and Python SDKs it can raise a JSON error. Use the JSON only when the stop reason is `end_turn`.